Sessions in Claude Code are independent of one another. Each new session begins with a fresh context window and does not include the conversation history of earlier sessions. Two mechanisms carry information across that boundary: auto memory, through which Claude persists learnings it saves as the user works, and CLAUDE.md, a markdown file where users write their own persistent instructions.